`code_execution_result`, `bash_code_execution_result` and `text_editor_code_execution_*_result` are response types of Claude's code execution tool, and each belongs to one generation of it:

| Response type | Tool version that returns it |
| --- | --- |
| `code_execution_result` | Legacy `code_execution_20250522` (Python only) |
| `bash_code_execution_result` | `code_execution_20250825` or later |
| `text_editor_code_execution_*_result` | `code_execution_20250825` or later |

The two newer types correspond to the capabilities of the current versions, Bash commands and file operations. The asterisk marks a family of types, not one literal name.